Teams that handle eDiscovery, regulatory needs, or DLP (data loss prevention) for an organization on Claude Enterprise can do that work through code. They can export retained conversations programmatically, and they can obtain activity logging for security monitoring in addition to what the audit logs provide. The Claude Enterprise interface that offers this programmatic access is the Compliance API.